At an insurance software firm, the repository-wide approval rules are still on trial, while the claims team already enforces rules for its own folder. The administrator marked one root rule to carry into subfolders, yet a claims pull request went through without meeting it.

Each Claude Approvals policy file has its own `mode`. The root `.claude/approvals.yml` has `mode: observe`, which only shows what its rules would decide. While the root file observes, none of its rules count under a directory's enforcing policy file. That includes rules marked `nested: inherit`, the setting that otherwise keeps a rule in force in subdirectories with their own policy file.

To make the inherited rule count, the administrator deletes `mode: observe` from the root file and merges the change into the default branch. The deletion enforces the root file's other rules too.